`cacheCreationInputTokens()` and `cacheReadInputTokens()` are accessors on the usage object of a response in the Claude Java SDK, reached through `response.usage()`. They are the values to check when verifying prompt cache hits. The first covers input tokens for cache creation, while the second covers input tokens read from the cache.

```java
System.out.println(response.usage().cacheCreationInputTokens());
System.out.println(response.usage().cacheReadInputTokens());
```